An Enterprise Admin API key is the credential that Claude Enterprise (claude.ai) organizations use to call the Admin API, and it is created in claude.ai. Among the core Admin API endpoints, only those for members, invites, and organization info (`/v1/organizations/me`) apply to these organizations. They can also call the Usage and Cost Analytics API, which is in beta and takes a key with the `read:analytics` scope.